**How to read what data-consolidate reports after a join**

The data-consolidate skill of the Claude for Manufacturing plugin emits a dataset and a data quality report. These steps help in going through the findings.

1. **Know what was joined.** The dataset is anchored on five entities: part, production work order, sales order, lot and asset. When "work order" appears, check which kind is meant. Production and maintenance work orders are kept distinct, since the two systems use that one word for different records.

2. **Look at the date window class before the rest.** Unmatched records are sorted into eight classes from `reference/mismatch-classes.md`, each shown on its own with counts and example rows. The skill checks the date window class first because most large mismatch counts trace back to it, and the other seven would otherwise point to problems that do not exist.

3. **Go through the integrity flags.** Checks run in code on every row, and each failure is a named value in `integrity_flags` that is counted and reported, never silently fixed. They cover:
   - the sign of a quantity (sales order and fulfilment lines are negative in NetSuite and positive in Infor M3);
   - a downtime event that ends before it starts, or whose duration disagrees with its own start and end;
   - a nonconformance report (NCR) whose part or date disagrees with the production work order it cites.

4. **Expect no total where units conflict.** Each versus box of twelve, or inches versus millimetres, is an integrity flag on the row that the report names. The skill tells Claude to list each quantity in its own unit, refuse a single total for that key and compute no conversion. The contents of a unit like `box12` must come from the plant.